No password exists in your system for someone who created an account by choosing **Continue with Claude** while adding your connector. When that person returns, what they need on your login page is a Claude sign-in button, shown next to the other ways to log in. Two more groups matter when you design for this beta feature. People who are never shown Claude's dialog box still depend on a functioning login page, and people who lose access to Claude need a plan from you.